**How to add an advisor to a Messages API request in Python**

The advisor tool lets the model handling a request (the executor) consult a higher-intelligence model (the advisor) for strategic guidance while it generates. These steps pair a Claude Sonnet executor with a Claude Opus advisor through the Anthropic Python SDK.

1. Confirm the platform. The tool is offered in beta on the Claude API, Claude Platform on AWS, and Claude Models on Google Cloud (Anthropic managed).
2. Call `client.beta.messages.create` and pass the beta header `advisor-tool-2026-03-01` in `betas`.
3. Put the executor in the top-level `model` parameter.
4. Add a tool of type `advisor_20260301` named `advisor` to `tools`, and put the advisor in that tool's own `model` field.

```python
client = anthropic.Anthropic()

response = client.beta.messages.create(
    model="claude-sonnet-5",
    max_tokens=16000,
    betas=["advisor-tool-2026-03-01"],
    tools=[
        {
            "type": "advisor_20260301",
            "name": "advisor",
            "model": "claude-opus-5-6",
        }
    ],
    messages=[
        {
            "role": "user",
            "content": "Build a concurrent worker pool in Go with graceful shutdown. Keep it brief.",
        }
    ],
)

print(response)
```

5. Look in the response's `content` for an `advisor_tool_result` block, which carries the advice. With `claude-opus-5-6` as the advisor, that advice is encrypted: the executor can read it and your application cannot. Choose `claude-opus-4-8` as the advisor if you want to read the advice yourself.

These steps apply to the Messages API. Managed Agents configures the feature differently: you set `advisor` in the agent's `multiagent` block, and that product has no `max_uses` or `max_tokens` options for the advisor.